An operations developer at a seed and garden supplier wants a short list of Claude security items that are waiting for a human verdict, kept apart from items known to be wrong.

Security posture, the claude.ai page that rates an organization's settings against Anthropic's recommended controls, has a result for exactly this list: `not_attested`, shown as Not attested. It belongs to manual controls, the ones a person decides because Anthropic cannot read the setting, such as `oauth_conditional_access`. Such a control is Not attested when no attestation (a person's recorded statement about the control) is in effect.

The Compliance API's current-results endpoint puts each listed control's result in `rating`, so the filter is small:

```python
def waiting_for_verdict(control):
    return control["rating"] == "not_attested"
```

Someone allowed to attest then records a verdict on the page in claude.ai, since the API cannot make attestations.